**What comes first in the earnings-analysis skill's workflow, and how long is it meant to take?**

Phase 1 is Earnings Data Collection, and the workflow estimates it at 30-60 minutes. This is the workflow of the earnings-analysis skill in the earnings-reviewer plugin of Anthropic's anthropics/financial-services repository. Step 1 of that phase is to identify the latest earnings period, and it has four parts. Claude is told to search for the latest earnings release, then to understand the company's fiscal calendar so that the quarter is read correctly. It must also pass a mandatory verification that the data obtained is the latest, and handle naming variations, since companies label their quarters and releases in different ways.